**A cache marker attached to the wrong thing**

Every night an agent for a dental supplier re-enters orders in a desktop program, resending the same tool definitions on each request. Its author wants them cached and plans to mark `screenshot` and `left_click` one by one. For the computer use toolset on the Claude API, that isn't allowed: `cache_control`, the prompt caching breakpoint, goes on the toolset entry only and marks the toolset definition.

```json
{
  "type": "computer_toolset_20260801",
  "cache_control": { "type": "ephemeral" }
}
```

A second rule concerns the conversation itself. Claude Opus 5.5 often sends several computer actions in one turn, which is called a batch action. When a breakpoint sits on any `tool_use` or `tool_result` block inside such a batch, it takes effect where the batch ends. Marking the second of five results therefore has its effect after the fifth.